A library-catalog assistant runs without thinking (Claude's reasoning before it answers) and searches holdings through tools. Its developer wants lighter responses for casual patrons and thorough ones for researchers, and wonders whether that requires two models or switching reasoning on.

Neither is needed. The effort parameter trades thoroughness against token efficiency within a single Claude model that supports it. It applies to all tokens in a response: text and explanations, tool calls along with their function arguments, and thinking when that is active. Because every output token is covered, effort works whether or not thinking is on.

The developer sets `output_config.effort` on each Messages API request, choosing a lower level for patrons and a higher one for researchers. One side effect matters for a search-driven product: at lower effort, Claude's tool calls are fewer and terser.